In her second week as a regulatory associate, a new hire is told to plan an early meeting with the FDA for two programs, a wearable monitor and an injectable medicine. She is unsure what each meeting is called. The README of the Clinical Trial Protocol skill in the GitHub repository anthropics/healthcare gives both names. It requires an FDA Pre-Submission meeting before proceeding with a clinical study, and it specifies a Q-Submission for medical devices and a Pre-IND meeting for drugs. The monitor therefore needs a Q-Submission, and the medicine needs a Pre-IND meeting. The skill, which drafts preliminary protocols in Claude Code, does not remove this requirement: its README states that generated protocols do not substitute for FDA Pre-Submission meetings.